**My Jest tests throw permission errors as soon as I run them inside Anthropic's sandbox tool. What's going on?**

A known cause is Watchman. It accesses files outside the sandbox boundaries, and under Anthropic Sandbox Runtime (`srt`) those accesses trigger permission errors. The project's README recommends running Jest with the `--no-watchman` flag to avoid these sandbox violations:

```bash
srt "jest --no-watchman"
```

With Watchman disabled, Jest runs with its built-in file watcher instead. The fix is a flag on the Jest command itself, passed inside the quoted string that `srt` runs.